**Q: We're moving to Claude Fable 5.2. Can we run in some log-only mode where edited histories get flagged but still succeed?**

There is no record-only mode on that model. The preserved-thinking check, which requires the `system` prompt, `tools` and earlier `messages` to match what produced each replayed `thinking` block, is enforced for every account on Claude Fable 5.2, Claude Mythos 5.2 and the 5.6 models. On Claude Mythos 5.1 it is enforced by default. When the Claude API enforces the check and a block fails, the default outcome is a 400 error. Dropping the thinking instead is opt-in, and it loses that reasoning silently rather than merely recording the mismatch, so plan to remove the history edits themselves.